# Review comments: an Azure Functions app calling Claude with a managed identity

The pull request adds a Python Azure Functions app that authenticates to the Claude API through Workload Identity Federation: it obtains a Microsoft Entra ID token for its managed identity and exchanges it for an Anthropic access token.

**Comment 1: wrong endpoint for this platform.** The fetch code was copied from our VM service. It sends a GET to the Azure Instance Metadata Service (IMDS) at `http://169.254.169.254/metadata/identity/oauth2/token` with `Metadata: true` and `api-version=2018-02-01`. That request is correct on VMs and VM Scale Sets, but IMDS is not reachable from Functions, App Service or Container Apps. Those platforms supply a URL in `IDENTITY_ENDPOINT`, with a different header and API version.

**Comment 2: drop the hand-written refresh loop.** The patch posts to `POST /v1/oauth/token` itself on a timer. The Anthropic SDK performs the exchange and refresh when it is handed a token provider, and it calls that provider again for each refresh.

Suggested replacement:

```python
import os

import anthropic
import requests
from anthropic import WorkloadIdentityCredentials


def fetch_entra_token() -> str:
    response = requests.get(
        os.environ["IDENTITY_ENDPOINT"],
        headers={"X-IDENTITY-HEADER": os.environ["IDENTITY_HEADER"]},
        params={"api-version": "2019-08-01", "resource": "api://<APP_ID>"},
        timeout=5,
    )
    response.raise_for_status()
    return response.json()["access_token"]


client = anthropic.Anthropic(
    credentials=WorkloadIdentityCredentials(
        identity_token_provider=fetch_entra_token,
        federation_rule_id=os.environ["ANTHROPIC_FEDERATION_RULE_ID"],
        organization_id=os.environ["ANTHROPIC_ORGANIZATION_ID"],
        service_account_id=os.environ["ANTHROPIC_SERVICE_ACCOUNT_ID"],
        workspace_id=os.environ.get("ANTHROPIC_WORKSPACE_ID"),
    ),
)

message = client.messages.create(
    model="claude-opus-5-6",
    max_tokens=1024,
    messages=[{"role": "user", "content": "Hello from Azure Functions"}],
)
```

**Comment 3: placeholders and identity selection.** Replace `<APP_ID>` with the client ID of the app registration that represents the Claude API audience. If the app carries several user-assigned identities, add `client_id=<IDENTITY_CLIENT_ID>` to `params` to pick one. The same parameter applies to the IMDS request in the VM service.